**Q: What are the types of Discernment in AI Fluency?**

There are three. The AI Fluency framework, taught in Claude Academy's AI Fluency Framework Foundations course, splits Discernment (the competency of thoughtfully evaluating AI outputs, processes and behaviors) as follows:

- **Product Discernment** evaluates the quality of AI outputs.
- **Process Discernment** assesses how the AI approached the task.
- **Performance Discernment** evaluates how the AI behaved during the interaction itself.

Each type points at a different object. If you ask Claude for an explanation, the explanation is the product, the approach it took to build the explanation is the process, and its conduct in the conversation with you is the performance.